Sign-ins with the OpenSSH client are multiple when Claude Desktop on a Windows device opens an SSH remote session. Each connection or reconnection signs in to the host at least twice, and every terminal adds one more. If the host itself runs Windows, it takes at least one further sign-in each time. All of these stay open together, which means a per-user login limit on the host has to leave room for them.